Weekly report generation and catalog tagging can finish later without anyone noticing, unlike a live conversation where a user watches for the reply. A cost review of a Claude API application separates these cases by asking, for each call path in the code, whether someone is waiting. Work with nobody waiting can accept added latency in return for lower spend at unchanged quality, which makes it a candidate for batch processing.